The Claude Code champion kit, Anthropic's guide for engineers who help their team adopt Claude Code, pairs four sharing locations with a format:

- **A `#claude-code` or general engineering channel:** discoveries and prompts, posted as a screenshot plus one or two sentences.
- **Pull-request descriptions:** the approach shown on real code, in a single line.
- **Standups or weekly written updates:** one sentence on one concrete outcome, which normalizes usage with leads and skip-level managers.
- **A team wiki:** durable patterns, custom skills and `CLAUDE.md` examples, on a short page linked from the channel topic.